An integration developer wants one extra beta value sent with the requests for a tunnel's CA certificate, and is unsure whether she must also list the tunnels beta by hand. The Anthropic Terraform provider gives `anthropic_beta_tunnel_certificate` an optional `betas` argument, a List of String, for this purpose.

The values in `betas` go into the `anthropic-beta` header in addition to two other things: `mcp-tunnels-2026-06-22`, which is always sent, and the provider's own `betas`. The header therefore combines the fixed tunnels value, the provider-level list and the resource-level list. She lists only her extra value on the resource and does not need to repeat `mcp-tunnels-2026-06-22`. If she needs nothing extra, she omits `betas` and keeps just the required `tunnel_id` and `ca_certificate_pem`.